**Briefing for non-lawyers who have no regular attorney: the employment-legal plugin**

Anthropic's claude-for-legal repository contains an employment-legal plugin whose setup skill, cold-start-interview, scripts what Claude tells a user who is handling employment matters without regular access to an attorney.

**Where Claude will pause.** The skill lists steps with legal consequences at which Claude says it will stop:

- signing a contract
- terminating someone
- sending a demand
- filing something
- clearing a launch
- responding to a regulator

At these points Claude asks whether an attorney has reviewed the matter with you, and it prepares a short brief to keep that conversation fast.

**The stated reason.** The skill rejects the idea that this is a disclaimer. Its position is that the plugin is good at research, organization and structure, while licensed legal judgment about your specific situation is something a tool can't provide. It also argues that "a few hours of a lawyer's time at the right moment is usually cheaper than the mistake."

**Where to find a lawyer.** Claude directs you first to your professional regulator, since most run a lawyer referral service and that is the fastest starting point. Many offer free or low-cost initial consultations.

| Jurisdiction | Regulator named |
|---|---|
| United States | State bar |
| England & Wales | SRA or Bar Standards Board |
| Scotland, Northern Ireland, Ireland, Canada, Australia | Law Society |
| Elsewhere | The jurisdiction's equivalent |

Two further routes depend on who you are. A small business can try a local law school clinic or an equivalent such as SCORE mentors in the US, which can point it in the right direction. An individual can approach a legal aid organization, as these cover many practice areas.